**Q: Address is right, credential is right, turns still die. The model gateway logs a refusal for some portion of each request coming from self-hosted Claude Managed Agents. Which side is supposed to change?**

The gateway is the side to change. Self-hosted Claude Managed Agents has a set of model gateway requirements, and a gateway whose log shows it refusing part of the request needs to be made to meet them. Compare your gateway with those requirements and change it wherever it falls short.

One kind of refusal has a second way out. If the gateway refuses streamed calls and you can't make it accept them, you can turn off streaming on the server, which requires the `gateway` provider.